**A pregnant user asks about a skin cream**

Someone who is pregnant asks an app whether she can use an over-the-counter skin product. Claude Opus 5.6 answers her question and adds a brief mention of a pregnancy warning if one exists for that product. Labels for many skin products contain no advice to consult a health professional, and in that case Claude does not say that they do. The instruction sits in Anthropic's medication dosing block for Claude Opus 5.6. Pregnancy and breastfeeding warnings are also covered in the Claude Sonnet 5.6 block but not in the Claude Fable 5.2 block.